Priya runs events for a mid-sized trade association. Her team plans everything in channels and threads, and she has heard that an AI helper is now available there. She assumes she must learn special commands or open a separate app before she can use it, so she keeps putting it off.

The helper is Claude Tag, and she works with it where the planning already happens: in the team's channels and threads. She writes to it the way she would write to a teammate. In the thread about the spring conference, she can tag Claude and write, "Please pull together the open questions from this thread so we can settle them on Thursday." This works once Claude Tag is installed in her team's workspace and she has access to it in that channel.